**"Start with approved use cases before restrictions"**

"Start with approved use cases before restrictions" is a tip in Claude Academy's "Generate an AI policy" use case, which walks a nonprofit through drafting an AI usage policy with Claude. The tip applies when the policy is presented to staff. It recommends opening with what staff can do with AI tools, giving donor communications, grant research and administrative tasks as examples, and covering the restrictions only after those permitted uses have been laid out.